In Claude Managed Agents, workload authorization grants let an agent get an access token for a third-party MCP server under its own identity. The exchange has three steps: Anthropic sends a grant to the token endpoint of the OAuth authorization server that protects the MCP server, that authorization server verifies the grant, and it returns an access token. The feature is in beta and available only by request. Teams that want to test their server ask for access at https://claude.com/form/workload-authorization-grants.